**The parties and sequence of MCP authorization**

The Model Context Protocol (MCP), in version 2026-07-28, bases its authorization on OAuth 2.1. The purpose is to secure the sensitive resources and operations of an MCP server so that its endpoints are reachable only by permitted users. No particular identity product is required; any authorization or identity system that meets the requirements will work. The flow applies to HTTP-based transports.

Three parties divide the work. The *MCP client* is an OAuth client that acts for a user. The *authorization server* authenticates that user and issues tokens. The *MCP server* is an OAuth resource server: it validates access tokens but issues none in that role. The authorization server may be its own service or be hosted with the MCP server.

The exchange begins when the client sends an MCP request with no token and receives a 401 response carrying a `WWW-Authenticate` header. The client then fetches the Protected Resource Metadata document, which lists the authorization servers that the MCP server trusts, and next fetches the metadata of an authorization server. It identifies itself with a pre-registered ID or a metadata document, records the issuer, and opens the authorization URL in a browser.

Once the user has logged in and consented, the browser delivers an authorization code to the client. The client validates the returned `iss` value against the recorded issuer before it uses the code. It then sends three things to the authorization server's `token_endpoint`: the code, the PKCE verifier that corresponds to the challenge it sent earlier, and the same `resource` value that appeared in the authorization request. An access token comes back, and the authorization server can choose to add a refresh token. Finally the client repeats the MCP request with the token.